"Which endpoint lists the files the agent just wrote?" asks a developer building a recipe-scaling tool for catering kitchens. The agent has produced a spreadsheet of ingredient quantities, and she wants to fetch it straight from the agent's folder over HTTP.

In self-hosted Claude Managed Agents, that folder is the working directory of the agent's sandbox, the environment where the agent runs its tools and keeps its files. On Kubernetes and Docker Compose the path is `/workspace`. No API serves this directory. The way to get the spreadsheet depends on what runs the sandboxes. On Kubernetes or Docker Compose, the agent uploads the file or runs `git push`, or she downloads session outputs with the Files API. With a worker she starts, she reads the directory after the turn. With a container started per session, she collects the files once the container exits.